**Where's the setting to give Claude Desktop's computer use full control of my terminal? It clicks but won't type.**

There isn't one. Computer use assigns each app an access tier by category, and the tiers can't be changed:

- **View only**: Claude sees the app in screenshots. This covers browsers and trading platforms.
- **Click only**: Claude clicks and scrolls but can't type or use keyboard shortcuts. This covers terminals and IDEs.
- **Full access**: Claude clicks, types, drags, and uses keyboard shortcuts. This covers most other apps.

Your terminal falls under click only. The caps steer Claude toward dedicated tools: shell commands go through Bash, and browser work goes through the Browser pane or Claude in Chrome when one is available.